A language-practice app has two Claude clients. The role-play client has three backup models for declined requests, and the vocabulary-quiz client has one. To save a few lines, the developer created a single object for tracking which model answered and handed it to both. Now the quiz client sometimes fails with a message that the state's index is out of bounds.

Both clients use client-side fallback, the beta SDK middleware on Claude Platform that retries a refused request on listed fallback models. The tracking object is its state object. The out-of-bounds error means that the state was shared with a middleware whose fallback list is longer, here the role-play client's list of three.

The developer fixes this by using a separate state object for each client. Within one conversation on one client, she still passes the same state with each request.